**Turn-scoped system messages: the breakpoint sits on the preceding user turn**

Turn-scoped system messages (`clear_at: "next_user_message"`, Claude Messages API beta, header `mid-conversation-system-clear-at-2026-08-21`) render for one turn and pair with a cache breakpoint on the final block of the user turn before them:

```json
[
  { "role": "user", "content": [
    { "type": "tool_result", "tool_use_id": "toolu_01", "content": "...", "cache_control": { "type": "ephemeral" } }
  ] },
  { "role": "system", "clear_at": "next_user_message", "content": "Report failures first." }
]
```

After the next user message clears the reminder, this breakpoint still matches, as does any earlier one. With it on that turn, just one assistant turn is reprocessed: the one between the cleared message and the new user message.